# Claude, Claude Code and Claude Cowork compared at the Scale stage

Anthropic's Founder's Playbook for building an AI-native startup gives each of three tools a distinct role once a company reaches the Scale stage and faces enterprise buyers, investors and analysts. GTM stands for go-to-market and SLA for service level agreement.

| Tool | Work the playbook assigns |
|---|---|
| Claude | Drafting and maintaining product documentation, support playbooks and SLAs; building market segmentation, messaging architecture, analyst relations strategy, sales playbooks and investor-facing metrics narratives |
| Claude Code | Auditing and hardening the codebase to enterprise reliability and security standards; building logging, monitoring, incident response tooling and observability; building interactive demo environments, integration documentation, sandbox tenants, API references and technical one-pagers |
| Claude Cowork | Tactical GTM execution: content pipelines, outbound sequences, analyst briefing logistics, newsroom and PR cadences, CRM hygiene, pipeline reporting |

Claude's writing serves two ends. The procurement documents turn institutional knowledge into a system that scales, which the playbook names as the first step toward enterprise-grade infrastructure. The GTM materials recast value propositions for public investors, enterprise buyers and Wall Street analysts, audiences with separate vocabularies and standards.

Claude Code's support tooling supplies what Discord-based community support never had to, and the observability layer is what makes SLAs enforceable. Its marketing builds exist because buyers want to evaluate products technically, a demand that a Loom video and sales deck no longer meet, and because they let GTM run asynchronously.

The playbook also has Claude Code encode industry edge cases, turning professionals' common frustrations into validation logic, prompt refinements or a Model Context Protocol (MCP) integration with a niche industry system. Its example is a specialist medical billing tool with logic for 340B drug program claims, on which a generalist AI tool breaks.